The agent deep link in the Claude Managed Agents Console follows this pattern, according to the CMA API reference (`cma-api.md`) of the launch-your-agent Claude Code skill:

```
https://platform.claude.com/workspaces/<workspace>/agents/<AGENT_ID>
```

`<workspace>` stands for the workspace segment and `<AGENT_ID>` for the id of the agent. The reference labels this pattern "confirmed in use". Its patterns for a single deployment and for a session carry a weaker label, since they are to be confirmed on first click.